A landscaping-quote assistant will ship on Microsoft Foundry (hosted on Anthropic). When a customer's season changes from summer to winter services, the developer wants to hand Claude fresh operator guidance, and his draft design sends a Managed Agents `system.message` event.

That event is how Managed Agents delivers a mid-conversation system message, an instruction added partway through a session. Managed Agents is not listed for this feature on Microsoft Foundry (hosted on Anthropic), so the design should use the Messages API, where the feature is available. He appends a message with `role` `"system"` to `messages` at the point where the guidance starts to apply. It cannot be the first entry.

Any of these models will accept it there: Claude Fable 5.2, 5.1 or 5; Claude Mythos 5.2, 5.1 or 5; Claude Opus 5.6, 5.5, 5 or 4.8; Claude Sonnet 5.6 or 5.5; and Claude Haiku 5.5.